**Symlink and copy steps in the Zoom Meeting SDK CMakeLists.txt template**

The CMakeLists.txt template in the partner-built Zoom plugin's Meeting SDK Linux reference (anthropics/knowledge-work-plugins) ends with three file operations. It creates the symlink `libmeetingsdk.so.1` pointing to `libmeetingsdk.so` inside `lib/zoom_meeting_sdk`, copies `config.txt` to `bin/`, and copies the SDK files into `bin/` too.

```cmake
execute_process(COMMAND ln -sf libmeetingsdk.so libmeetingsdk.so.1
    WORKING_DIRECTORY ${CMAKE_SOURCE_DIR}/lib/zoom_meeting_sdk
)

configure_file(${CMAKE_SOURCE_DIR}/config.txt ${CMAKE_SOURCE_DIR}/bin/config.txt COPYONLY)

file(COPY ${CMAKE_SOURCE_DIR}/lib/zoom_meeting_sdk/ DESTINATION ${CMAKE_SOURCE_DIR}/bin)
```